# Troubleshooting the Claude apps gateway after Claude Code 2.1.295

These entries cover behavior that arrived in Claude Code 2.1.295 (October 8, 2026). An upstream is the service, such as Amazon Bedrock or the Anthropic API, to which the gateway passes a request.

**A slow Bedrock, Vertex or Foundry stream ends in a 502.**
Check whether `timeouts.upstream_ttfb_ms` is set. The release made a configured value apply to those and other cloud upstreams. A stream that has not started within the limit fails over or gets a 502.

**A support case needs the provider's request ID.**
Look in the gateway's `inference` audit event. It gained `upstream_request_id`, which holds the ID issued by Amazon Bedrock, the Anthropic API or another upstream.

**A telemetry record has to be matched to the audit log.**
Search the log for the record's `request_id`. The gateway started adding a `request-id` header to successful inference responses so that the value in Claude Code telemetry and the one in the audit log agree.

**The gateway warns at startup about a `desktop` policy key.**
This happens when the key is unknown to the Claude Desktop schema bundled with the gateway. Since this release the gateway starts anyway and serves the key, so a new Claude Desktop setting does not call for a gateway upgrade.

**`/login` does not open on the gateway, and the machine has no managed settings.**
Put two keys in your own user settings, replacing the example address with your gateway's:

```json
{
  "forceLoginMethod": "gateway",
  "forceLoginGatewayUrl": "https://gateway.example.com"
}
```

Support for these keys in user settings was added for machines with no managed settings.